**Questions a solo developer asks before using the Rate Limits API**

*I want my code to know my Claude API rate limits. Is there an endpoint for that?*

Yes. The Rate Limits API, one part of the Claude Platform Admin API, returns the rate limits configured for an organization and for its workspaces. The information is the same as what the Rate limits page in the Claude Console displays. The API also writes: it can set a workspace's rate limits and clear them again.

*My Console account is just me. Can I generate an Admin API key?*

Not yet. An individual Claude Console account can't create one. Set up an organization first, on the Organization settings page at `platform.claude.com/settings/organization`. If you work at a company that already has a Claude Console organization, you can use the Admin API with that organization.

*My company is on the claude.ai Team plan. Does that count?*

It doesn't. Organizations on the claude.ai Team plan have no access to the Admin API, and so none to the Rate Limits API.

*Which credentials do the endpoints accept?*

Three kinds work:

- a Console Admin API key
- an access token that has the `org:admin` scope
- a personal or service account key scoped to the organization, which acts with the permissions of its user or service account

*Will a workspace key do if I only want that workspace's limits?*

No. Any key scoped to a single workspace, workspace keys included, doesn't work with these endpoints.

*Where do I put the key once I have it?*

Put it in the `ANTHROPIC_API_KEY` environment variable. The Anthropic SDK's default client and the CLI both read the Admin API key from there.